A project's usage tags (beta) in Claude Desktop on 3P are filled in at two points: when the user creates the project, and in the **Tags** section of the project's page. Usage tags are labels that an administrator defines to show what work costs, and they need Claude Desktop 18.57950.1 or later. Everything in the project receives the project's tags and can't carry any others.